**Checking whether Claude held anything back**

After a push triggers another review of a GitHub pull request, an author may wonder whether some issues went unreported, since such a review centers on recent changes and posts fewer nits and pre-existing bugs. The place to check is the review body, where Claude Code Review writes its summary. If an automatically started later review omitted findings, a sentence there gives their number.